Devon writes grant applications for a youth literacy nonprofit. A report to a funder is due on Friday, the board meets the following week, and he also owes a phone call to a longtime supporter whose past gifts he cannot remember.

His organization keeps its supporter information in Givebutter, so the Givebutter app for Claude fits all three jobs. The app can find and summarize donor and contact records, giving history and engagement, which prepares him for the call. It can also pull the numbers needed for board updates, grant reports and end-of-month reconciliation. Once the Givebutter account is connected to Claude, Devon asks for a summary of the supporter's giving history, then asks for the figures that his grant report and the board update require.